# Following one request through an MCP tunnel on Claude Platform

Suppose an agent needs a tool from a private Model Context Protocol (MCP) server that has been exposed through an MCP tunnel, a research-preview feature of Claude Platform. The path looks like this.

1. **Addressing.** Every exposed server has its own hostname under the tunnel domain, such as `docs.<your-tunnel-domain>`. That hostname was either attached to the agent in the Claude Console or passed to the Messages API through the MCP connector.
2. **Outer layer.** Anthropic and the transport provider, Cloudflare, use mutual TLS (mTLS) with IP validation. This keeps unauthorized clients from reaching the tunnel.
3. **Crossing Cloudflare's network.** The payload travels inside a second, inner TLS session that runs from Anthropic's back end to your proxy. Only you hold the certificate that terminates it, so Cloudflare cannot read the request or the response, and network intermediaries cannot inspect them either. Cloudflare does receive connection metadata. Anthropic does not connect until a CA certificate is registered, so payloads never cross Cloudflare unencrypted.
4. **Entering your network.** cloudflared, Cloudflare's open-source connector, carries the encrypted traffic to the proxy over a connection that it opened outward to the tunnel edge. Its connections are outbound-only.
5. **Routing.** The proxy, Anthropic's routing component and the second half of the tunnel stack, terminates inner TLS, confirms that the upstream IP is inside an allowed range, and forwards the request to the server that matches the hostname.
6. **Authorization.** OAuth on the MCP server guards against unauthorized use of its tools, even by traffic that has already been authenticated to the tunnel.

Steps 2, 3 and 6 are the three independent security layers that protect every request.